**Q: I believe the CodeRabbit plugin in Claude Code lets me limit a review to work I haven't committed yet. Is that so, and what other choices are there?**

That is correct. The review command of the CodeRabbit plugin for Claude Code, `/coderabbit:review`, supports different scopes, meaning different sets of changes to examine. Reviewing only uncommitted changes is one of them. You can also review all changes, review only committed changes, or compare against a specific branch like `main`. Someone midway through an edit might pick the uncommitted scope, while someone finishing a feature branch might compare it against `main`.